**Q: My notes say to click "Create a skill," but my Claude Desktop (Claude for Government) shows "Create a plugin." Did skill creation get removed?**

Skill creation is still there under a different label. The wording depends on your Claude Desktop version in Claude for Government:

| Earlier than 19.39161.0 | 19.39161.0 and later |
|---|---|
| **Create a skill** | **Create a plugin** |
| **Upload skill** | **Upload plugin** |
| **Save skill** | **Save plugin** |

Your notes match the older labels. On your version, **Create a plugin** is how you write a skill (instructions that Claude loads for a matching task), **Upload plugin** uploads a skill file, and **Save plugin** saves a `SKILL.md` file that Claude shows in Chat. All three assume that your administrators let you create skills.